**Catching out-of-bounds numbers and wrong units**

When the worker in Anthropic's clinical-note-extract skill (anthropics/healthcare) pulls a number from a clinical note, it records the unit exactly as written. A schema author who wants a unit mismatch flagged states the expected unit in `check.unit`, which is optional, and sets `min` and `max` so that a `value` falling outside `[min, max]` is flagged too. These three parameters belong to the `range` kind of check. The skill's example bounds a percentage between 5 and 150:

```json
"check": {"kind": "range", "min": 5, "max": 150, "unit": "%"}
```